**The 50K-character threshold and the skipped login shell**

To cut context window usage, Claude Code lowered the size above which tool results are persisted to disk from 100K to 50K characters. For better command execution performance, it also made skipping the login shell (`-l` flag) the default in BashTool, on the condition that a shell snapshot is available. Before that, users had to set `CLAUDE_BASH_NO_LOGIN=true` to get the skip. Version 2.1.51 is the release that carried both changes.